`top_k`, `top_p` and `temperature`, the three sampling parameters of a Claude API request, no longer exist for Opus 4.7, Opus 4.8, Fable 5/5.1/5.2, Claude Opus 5, Claude Opus 5.5, Claude Opus 5.6 and Claude Sonnet 5.6. A request to one of these models that includes any of the three gets HTTP 400, and the repair is to delete the field. Claude Sonnet 5.6 has one narrow allowance: before API version `2026-10-21` it can accept a default value.